**In TypeScript I turn off the worker's idle timeout with `0`. Same value in our Python and Go workers?**

Each language has its own form. On `EnvironmentWorker`, the SDK helper for self-hosted Claude Managed Agents (beta), this option sets how long the worker waits on an idle session before it finishes with that session. The default is 60 seconds.

| Language | Option | Wait 5 minutes | No limit |
| --- | --- | --- | --- |
| Python | `max_idle` | `300` | `None` |
| TypeScript | `maxIdleMs` | `300_000` | `0` |
| Go | `MaxIdle` | `anthropic.Ptr(5 * time.Minute)` | `new(time.Duration)` |

Time that a session spends idle with a `requires_action` stop reason doesn't count toward the limit, so you don't need a longer value to cover those waits.